A `null` in `display_name`, `description`, `manifest_version`, `release_notes`, or `components` is ambiguous in the Claude Enterprise Plugins API while the organization's customer-managed encryption key is unavailable. These five fields are encrypted with that key, and during the outage the `null` values can show up on every plugin and every version in a response. Such a value is no evidence that the field was left undeclared.